**When the user interrupts a tool loop, and when a reminder should expire**

A user types "skip the slow tests" while Claude is working through tool calls on the Claude API. On a model with preserved thinking, the application adds those words to the user message. Now take a nudge from the application itself that matters for the coming turn alone. Sending it as a regular `role: "system"` message and removing it afterward would invalidate the thinking that followed it. The right vehicle for this single-turn reminder is a system message that clears itself.